**Seeing the whole skill file as of round 6**

Patches describe differences, so reconstructing a skill file's round-6 state from them alone would require applying each earlier one in order. Eval hill-climbing on a Claude-powered app avoids that work by storing the entire post-change artifact every round, whether it is a skill file, a system prompt or something else. The `/claude-api hillclimb` loop keeps this snapshot in addition to the patch, in the round's `vN/` directory, with `vN/skill.md` as one example of the filename.